**Worked example: a ticket classifier that writes to the cache and never reads from it**

A support team classifies tickets through the Claude API. Each request carries the same long block of few-shot examples followed by one ticket. Prompt caching matches on the prefix: the cache key comes from the exact bytes of the prompt up to a `cache_control` breakpoint. The first version joined examples and ticket into one text block and marked it, so the breakpoint sat after the ticket.

Consider three requests. Each prefix ends in a different ticket, so each request writes its own cache entry, and no later request ever reads one.

The repair moves the breakpoint to the point where the common material stops. The user message becomes two text blocks in the JSON request body:

```json
"messages": [{"role": "user", "content": [
  {"type": "text", "text": "<few-shot examples and labeling rules>", "cache_control": {"type": "ephemeral"}},
  {"type": "text", "text": "<this ticket>"}
]}]
```

Only the first block is marked. The ticket block stays unmarked because its text is new on every call. The same split suits retrieved documents or fixed instructions followed by a changing question.

Later the team adds a multi-turn review chat and wants to change the labeling rules partway through. Rewriting the top-level `system` field would alter bytes that render before all of the conversation, and every cached turn would be processed again without the cache. Appending `{"role": "system", "content": "..."}` to `messages[]`, called a mid-conversation system message, places the new rule behind the history and leaves the cached prefix untouched. That option depends on model and platform; Claude Opus 5.5 is a supported model, and Claude Sonnet 5 is not.